The `ant` CLI accepts a Linked billing customer's OAuth access token through `ANTHROPIC_AUTH_TOKEN`, but it sends `ANTHROPIC_API_KEY` instead whenever that variable is also set in the process. Any Anthropic SDK client that picks the token up from `ANTHROPIC_AUTH_TOKEN` makes the same substitution. In Linked billing, part of the Claude Platform OAuth beta, the access token is a credential that can bill only one customer. Once the key replaces it, the Claude API authenticates the request with the key, and the limit to that customer is gone.